**The six sheets in Claude Academy's program toolkit example**

Claude Academy's program toolkit example concerns a tech workforce preparation program for young adults in Detroit. In it, Claude produced an Excel workbook of six interconnected sheets:

1. Executive Dashboard
2. Program Design Template
3. Logic Model
4. SWOT Analysis Matrix
5. Evaluation Framework
6. Resource Planning